**Decision guide: does the Guest Lecture Series: Leadership in Engineering fit your role?**

Anthropic offers several webinar series on claude.com, aimed at different audiences. The questions below help in deciding whether "Guest Lecture Series: Leadership in Engineering" is the suitable one.

**Do you lead engineers, and is AI changing that job?** This series was built for engineering leaders in that position. The changes it has in mind range from roadmap planning to decision-making.

**Are your questions about teams, roadmaps or careers?** The series offers lessons on three subjects in the AI era: leading engineering teams, making roadmap decisions, and career paths.

**Do you want to question the speaker?** Every session has three parts to its coverage:
- lessons from leaders who are running large engineering teams today;
- clear learning objectives that an attendee can evaluate, apply or debate;
- open discussion and Q&A with the speaker.

**Is your need a different one?** Other Anthropic series address other audiences:
- "Claude in Production: Executive Briefings" consists of live briefings for technology and security leaders on what it takes to run Claude safely at enterprise scale.
- "Build faster with Claude on Google Cloud" is a technical series from Anthropic and Google Cloud, built for developers.
- "From manual coding to multi-agent orchestration" includes getting started with Claude Code in an hour.

Someone who answers yes to the first three questions matches the audience, topics and format of the Guest Lecture Series: Leadership in Engineering.